Working from the head office, Gabriel trims his Claude Enterprise organization's accepted addresses down to the office network. The call succeeds, so he assumes the nightly batch servers in the data center are safe too.

That assumption is wrong. The Claude API's Replace IP Allowlist endpoint (`POST /v1/organizations/ip_allowlist`, in beta, header `anthropic-beta: admin-ip-allowlist-2026-10-22`) makes two checks while the list is enforced. The list cannot be empty: that returns 400 `ip_allowlist_cannot_remove_last_range`, and the way out is to add a range or turn enforcement off first. The list must also include the address the request comes from, or the call returns 400 `ip_allowlist_would_lock_out`.

Only the caller's address is checked, so a replace can shut out the organization's other systems. Gabriel has to put the batch servers' range in `ip_ranges` himself.